A gardening app lets Claude ask for the local temperature before advising on frost protection. The developer has the reading from her weather function and is about to paste it into the chat as a sentence such as "the function said 15 degrees."

The Claude API has a dedicated structure for this, the `tool_result` block, sent in a `user` message:

```json
{
  "role": "user",
  "content": [
    {
      "type": "tool_result",
      "tool_use_id": "toolu_01A09q90qw90lq917835lq9",
      "content": "15 degrees"
    }
  ]
}
```

`type` is always `tool_result`. `tool_use_id` repeats the `id` of the `tool_use` block in which Claude requested the tool, which links the answer to the call. `content` holds the output and is optional. A further optional field, `is_error`, is set to `true` when the tool failed or when the call was invalid.